**Keeping a large document or table out of the context**

Suppose a Claude API task needs one page of a long manual, or a few values from a large table. Sending the whole thing inline fills the context with content the task never uses. For the manual, give the model a tool that hands back only the relevant page or fields. With the table, let the model run queries against the file inside a sandbox, using code execution. Both techniques fall under making access efficient.